Two consultants hear that Anthropic's old course site is closing. Arjun trains through his firm's membership in Anthropic's partner program. Colette's employer enrolled her in courses months ago. Both wonder whether to act.

The web address decides it. Arjun learns on anthropic-partners.skilljar.com, the training site for companies in the partner program, and the shutdown doesn't affect that site.

Colette's company set her up on anthropic.skilljar.com, which closes in early December. After that she can't sign in, see her history, or download certificates there. She should import her own history into Claude Academy before it closes, signing in to Academy with a Claude account that uses the same email she used on Skilljar, and save any certificate PDFs she wants. For anything else her company arranged on that site, she should check with whoever runs her training program.